An agent in Claude Managed Agents can reply to a message and carry on with its task while a tool call is still in progress. If one call is waiting for approval, that wait applies to that call alone. The feature that provides this behavior is async tools. It may raise the cost of running the agent, and it can be switched off.